**I don't have a passport. Which other documents count for Claude's ID check?**

A passport is only one option. Identity verification on Claude accepts original, physical, government-issued photo IDs from most countries. Besides passports, common examples are a driver's license, a state or provincial ID card, and a national identity card.

Whichever you pick has to meet every one of these conditions: it was issued by a government, it is clearly legible, it is undamaged, it has not expired, and it includes a photo of you. An expired driver's license fails on the date, and a card with no photo fails however official it is.